**Client setup before the first slow tool call: Rust, Java, Go**

A test run that outlasts its request is normal with Claude's async tools, where the application answers a call as running and reports the outcome later. To keep a passing API overload from ending the loop during that time, raise the retry count to 10 when you build the client. The Rust SDK does it on `ClientBuilder`:

```rust
anthropic::ClientBuilder::from_env().max_retries(10).build()?
```

The Java SDK does it on the `AnthropicOkHttpClient` builder:

```java
AnthropicOkHttpClient.builder().fromEnv().maxRetries(10).build()
```

The Go SDK passes `option.WithMaxRetries` to `NewClient`:

```go
anthropic.NewClient(option.WithMaxRetries(10))
```